When should a forum assistant stop working? Its developer lets Claude Opus 5.6 publish posts through a tool, and her Python loop around `client.messages.stream(...)` follows one home-made rule: if a tool call is present, run it; otherwise quit.

The Claude API's `stop_reason` needs to be part of that rule. A manual streaming tool loop exits without running anything in three cases: `stop_reason` is `end_turn`, `stop_reason` is `refusal`, or `response.content` holds no `tool_use` blocks, as with a text-only answer.

```python
tool_uses = [b for b in response.content if b.type == "tool_use"]
if response.stop_reason in ("end_turn", "refusal") or not tool_uses:
    break
```

Her rule fails on the refusal case. A refusal can cut a `tool_use` block off partway through its input, so the block may be present yet incomplete. A tool call inside a refused turn must not be executed. Handle `pause_turn` before this test, since that turn is re-sent.